Copying a resource's path value into a prompt sends the agent to the wrong place in Claude Managed Agents (beta). If an upload was attached with `mount_path: "/survey.csv"`, the instruction "count the rows in `/survey.csv`" names a location where the file is not, and the agent's working directory, `/workspace` by default, does not hold it either. The instruction should read "count the rows in `/mnt/session/uploads/survey.csv`", using the full `/mnt/session/uploads/...` path.